A system backed by evidence, rather than the lowest possible agent count, is the goal that governs when a subagent may be removed under the single-agent-loop skill in Anthropic's anthropics/single-agent-loop-kit repository. Each change is run against one unchanged eval, once before and once after, and the subagent goes away only if the measurements show that whatever replaces it holds up. Deciding to keep a subagent counts as a fine result of the process.